**Q: I found a `slack_workspace_claim_revoked` entry in the Compliance API, and its `slack_team_id` starts with E. That means a whole Enterprise Grid was disconnected, doesn't it?**

Not necessarily, because legacy workspaces exist with E-prefixed team ids. In `GET /v1/compliance/activities`, this activity (the `SlackWorkspaceClaimRevoked` object) records that a Slack workspace or Enterprise Grid organization was disconnected from your organization for Claude in Slack. The required `slack_team_id` holds either kind of id, and you should use `scope`, never the value's prefix, to tell which. With `workspace`, the value is a Slack team id and one workspace was affected. With `enterprise_grid`, it is an Enterprise Grid org id, and the revocation covers every workspace in that Grid organization. Note that `scope` is optional and nullable.